Progress updates are treated differently from thinking in the usage that a Claude API response reports. Their full length is added to `output_tokens`, the count billed for the response. They are excluded from `thinking_tokens`, the field under `output_tokens_details` that reports the part of the output spent on thinking. A response that contains progress updates is therefore billed for them even though the thinking count never reflects them.